# Where a message is sent decides whether Claude Tag needs a mention

Claude Tag treats a message differently depending on where it appears in Slack and who wrote it. In several places it answers with no @-mention at all.

The one-to-one direct message (DM) is the simplest case. Claude Tag always replies there, since every message in that conversation is addressed to Claude already.

Threads come next. After Claude has joined a thread, each further reply in it reaches Claude without a second mention. The exception is a thread that you have quieted.

Top-level messages in a channel, meaning those posted outside any thread, are less predictable. Under the default value of the channel's **How Claude participates** setting, Claude reads them and answers only some of them on its own, namely those it judges warrant a reply. A top-level message in a group DM that includes Claude also gets an untagged reply only sometimes. For a channel, this means that `@Claude` is not a requirement for a reply. It is the way to guarantee one.

Messages from other apps and bots form a separate category. Claude reads an untagged one as context and does not reply to it. An app that wants an answer has to include `@Claude` in its message, and in some cases even that mention goes unanswered.

| Location or author | Reply with no mention |
| :- | :- |
| One-to-one DM | Always |
| Thread Claude has joined | Yes, unless quieted |
| Channel, top-level | Sometimes, under the default setting |
| Group DM, top-level | Sometimes |
| Another app or bot | No |